**Timeline: how a page unfolds in the On-Call Kit's Ladder field**

In Anthropic's On-Call Kit (anthropics/oncall-kit, a reference implementation that is not maintained), rule 3a of CLAUDE.md has Claude write to a monthly log, built from `templates/paging-log.md`, each time it decides to page or not to page. One field of each entry, Ladder, traces the escalation of a page. The times below are the template's sample times.

**02:14.** The page is sent, and Ladder records the time.

**02:19, first branch.** A human acknowledges the page. Ladder reads "paged 02:14 → acked 02:19 by a human", where an ack is an acknowledgement.

**02:29, second branch.** The deadline passes with no ack. The page is escalated once, to a group written as `@{{group}}`.

**After that escalation.** Ladder names the terminal step that was taken.

Some pages do not follow either branch cleanly. The template calls these partial states and gives each one its own line:

1. An ack-then-silence nudge is logged for the case in which an acknowledgement is followed by silence.
2. A re-fire after ack, meaning an alert that fires again once it has been acknowledged, counts as a new decision and receives a new entry.
3. An unconfirmed page goes to the fallback path, written in the template as "page-unconfirmed → fallback path".

Whichever route the page took, the entry ends with the Links field. It points to three things: the alert, the thread and the incident record.